`new_tab` needs no parameters in the Claude API's browser use tool (`browser_toolset_20260801`); its `input` is empty. Your executor opens the tab, activates it, and returns the full tab inventory with exactly one `tab_opened` state change that names the active tab:

```json
{
  "type": "browser_state",
  "tabs": [
    { "tab_id": "tab-1", "title": "Documentation", "url": "https://example.com/docs" },
    { "tab_id": "tab-2", "title": "Pricing", "url": "https://example.com/pricing" },
    { "tab_id": "tab-3", "title": "", "url": "about:blank", "active": true }
  ],
  "state_changes": [{ "type": "tab_opened", "tab_id": "tab-3" }]
}
```

From this block, Claude gets `Created new tab with tab_id: tab-3, URL: about:blank. It is now the current tab.`